Tracking caching costs for a game studio, an operations analyst sees something odd in the logs of the studio's LLM gateway, the proxy between Claude Code and the model provider. After one rejected request, the caching marker sits on a different message, and it stays there for the rest of the day.

Claude Code attaches `cache_control` markers for prompt caching, including to `role: "system"` entries appended mid-conversation. When the upstream rejects only the `cache_control` marker on such a system message, Claude Code keeps the system messages and retries once with the marker moved. The marker goes on the last entry in `messages` that isn't a system message, both in that retry and in later requests until Claude Code exits. The gateway should forward `cache_control` unchanged wherever it appears; without the markers, the conversation bills as uncached input on every turn.